The Claude SDKs treat `stop_reason: "schema_enforcement_failed"` as an ordinary return: they raise no API error and make no retry. Claude Opus 5.6 and Claude Sonnet 5.6 give this stop reason when structured output never matches its JSON schema. In a batch, the same request is reported as `succeeded`. Detecting the failure therefore takes an explicit comparison.

```python
if response.stop_reason == "schema_enforcement_failed":
    ...  # discard the response; no API error was raised
```